**Q: I'm new to Zoom's co-browsing SDK and I've run into two error numbers while testing, 1004 and 1008. What are they trying to tell me?**

Both mean you crossed a session limit. The `zoom-cobrowse-sdk` skill in the partner-built Zoom plugin for Claude lists them this way. Error 1004, `SESSION_COUNT_LIMIT`, concerns concurrency: the Zoom Cobrowse SDK allows only 1 active session per browser. Error 1008, `SESSION_PIN_INVALID_FORMAT`, concerns the PIN, the code a customer gives an agent so the agent can join the session. A PIN code can be at most 10 characters long. For 1004, check whether that browser already has a session active; for 1008, check that the PIN fits within 10 characters.